Statutory definitions and legal bases are amended often, so research for a Privacy Impact Assessment has to be confirmed as current, with any uncertainty flagged for an attorney to verify. The same care covers sector-specific law: where HIPAA, GLBA, COPPA, FERPA or another sectoral regime applies, Claude is instructed to look up the basis or disclosure rules particular to that regime. Anthropic's claude-for-legal privacy-legal plugin sets out these requirements in its pia-generation skill.